The `/deny` action for Claude Enterprise spend limit increase requests, `POST /v1/organizations/spend_limit_increase_requests/{id}/deny`, gives a different result for each request status. A `pending` request, which is a member's open ask for a higher limit, becomes `denied`. A request that is already `denied` is returned as it stands with HTTP 200, so repeating the call is harmless. A request that is already `approved` causes the call to be rejected. The caller needs an Enterprise Admin API key with the `write:spend_limits` scope. The Spend Limits API, which includes this endpoint, is not available to Claude Console organizations.